The only recovery plan for a wedding-venue booking startup's new network script is a saved copy of the old ranges: if a change locks people out of Claude, paste the copy back. That plan has two gaps.

First, someone must be able to reach a place to fix the list. Before the first write through the Claude Admin API's IP allowlist feature (beta), read `GET /v1/organizations/ip_allowlist` and check `enforcement.admin_access` for a way back in. While the allowlist is on, `any_address` means admins or owners can open the settings page from anywhere, if the page is available to the organization; test that from outside the list before relying on it. `listed_addresses_only` limits them to listed addresses.

Second, the copy may not restore everything. A removed range that is over the allowlist limits can't be added back.